A trivia app keeps next month's answer key out of staff conversations with Claude by scanning uploaded documents. One day the key gets through after Claude is given only the file's path and a tool reads the file.

The scanner runs in an AI security server for Inference hooks, available only to Claude Enterprise organizations, and looks only at `attachment` blocks. Document text can arrive in an `attachment`, `text`, or `tool_result` block, so all three need checking. When Claude gets just an attachment's file path, the transcript holds only the text that tools return from that file.

```python
def scannable_text(messages):
    for message in messages:
        for block in message["content"]:
            if block["type"] in ("text", "attachment"):
                yield block.get("text") or ""
            elif block["type"] == "tool_result":
                yield block["content"]
```

The `or ""` covers attachments such as images, whose `text` is `null`.